Every Friday afternoon, Gaurav spent two hours scrolling through tickets and chat threads to write a progress note for executives, then rewrote it for engineers who wanted different detail.

The `/stakeholder-update` command of Anthropic's Product Management plugin generates weekly, monthly or launch status updates. Each is tailored to its audience, whether executives, engineering or customers, and the command pulls context from connected tools. The plugin's `stakeholder-comms` skill covers update templates by audience, risk communication and decision documentation.

The plugin's example workflow opens this way:

```
You: /stakeholder-update
Claude: What type of update? (weekly, monthly, launch, ad-hoc)
You: Weekly update for the exec team
```

In the example, Claude pulls context from the project management tool, chat and docs, then generates an executive summary with progress, decisions, risks and next milestones. Without connected tools, Gaurav would provide that context manually.